**Grab the files first or kill the sandbox first? Self-hosted Claude Managed Agents, session already ended, code looks suspicious.**

Each order costs something, so decide before you run the stop. Because the session has ended, stopping its sandbox can delete its files; copying them beforehand is how you keep them. But the sandbox's code doesn't stop while you copy, so suspicious code gets that whole time to keep running. Weigh how much you need the files against how much longer you can let the code run. One more loss to expect from the manual stop: any memory edits that the worker hasn't uploaded yet are gone.